Only one 1080p stream is allowed at a time, which explains a Zoom web SDK app where 720p succeeds and 1080p fails; checking concurrent streams is the remedy. CORS headers that differ between environments explain an app whose HD video works in dev but not in prod; verifying the production headers is the remedy there. Both diagnoses come from the partner-built Zoom plugin for Claude, in the troubleshooting table of its HD video resolution guide.